**A circuit-board agent that swaps toolkits mid-job**

An electronics design agent on Claude Opus 5.5 works in phases within one conversation. When layout ends and checking begins, the code replaces the tool list. Meanwhile a footer shows thinking summaries, the readable digest of the model's reasoning, as they come in.

Both habits match pitfalls that Anthropic named when Claude Opus 5.6 (`claude-opus-5-6`) launched on December 21, 2026.

First, code written for Claude Opus 5.5 can break on Claude Opus 5.6 if it edits a conversation's system prompt, tools, or earlier messages. The tool swap is such an edit.

Second, on Claude Opus 5.6, thinking summaries arrive after the reasoning ends. The footer needs another progress indicator for the wait.

Before switching, the developer should work through Anthropic's Claude Opus 5.6 migration checklist, since these breakages were given as examples.